The Mobile app restriction setting (Claude Team and Enterprise plans) has current limitations. Blocked apps may still show some notifications: those sent before the restriction, product updates from Anthropic (not in Claude Duet), and ones from users' other accounts or organizations. Mobile browsers may show notifications too, including short previews of Claude's responses. Dictation and read aloud may occasionally work in blocked apps, Claude Duet included. With Block unmanaged apps, some web content inside Claude for iOS, such as artifacts, may still open. Computers that run Android are treated as mobile devices.